# Questions and answers: where blocks and refusals surface in the TypeScript Agent SDK

**My `UserPromptSubmit` hook blocked a prompt. Where does the reason appear?**
Hook feedback of that kind travels in `SDKInformationalMessage` (`type: "system"`, `subtype: "informational"`), the general banner that also carries Claude Code's warnings, notices and other non-error status lines. Display its `content` as plaintext at its `level`: `"info"`, `"notice"`, `"suggestion"` or `"warning"`.

**Why do some banner lines begin with `PostToolUse:Bash says:`?**
That prefix is a hook's name. On Claude Code v2.1.227 or later, a hook's `systemMessage` can be delivered as an `SDKInformationalMessage`, with the name placed at the start of each line.

**I pass a `canUseTool` callback. Which denials come as `permission_denied` messages?**
`SDKPermissionDeniedMessage` is the event for tool calls denied without an interactive prompt. Under the default `permissionPrompts: 'host'`, prompts are sent to your callback, and the event covers the denials that Claude Code reaches on its own, without consulting it.

**I set an MCP prompt tool in `permissionPromptToolName` and see no such events. Is that a bug?**
No. By default the event doesn't report denied tool calls in that configuration. The result message's `permission_denials` is the authoritative record of denials.

**What changes with `permissionPrompts: 'none'`?**
Claude Code denies the calls that would have prompted, and setting `canUseTool` or an MCP prompt tool as well doesn't alter that. `SDKPermissionDeniedMessage` then reports these denials together with the ones Claude Code decides itself, apart from denials decided on the `PreToolUse` hook path, which it always skips. This requires Claude Code v2.1.259 or later.

```typescript
import { query } from "@anthropic-ai/claude-agent-sdk";

for await (const message of query({
  prompt: "Run the checks",
  options: { permissionPrompts: "none" },
})) {
  if (message.type === "system" && message.subtype === "permission_denied") {
    console.log(message.tool_name, message.message);
  }
}
```